**Reviewing a pull request that calls Claude Sonnet 5.6 on Amazon Bedrock. Anything platform-specific I should look for?**

Compare every feature the code uses with the list of missing features on the `bedrock-runtime` endpoint's documentation page. Claude Sonnet 5.6 and Claude Opus 5.6 are served on Bedrock only through `bedrock-runtime`, unless Anthropic's docs add Mantle, so that endpoint's gaps apply to them. It is the same check you would make for Claude Fable 5.2 or Claude Mythos 5.2, which Bedrock also serves only there.

One concrete item for the review: if the request sets `cache_control` at the top level for automatic prompt caching, `bedrock-runtime` returns a 400. Ask the author to switch to explicit cache breakpoints.